**I never touch old messages, yet Claude's thinking gets invalidated after a round trip through my code. What could be doing it?**

Look at your serializer and your stream parser. On Claude models with preserved thinking, such as Claude Opus 5.6, a thinking block depends on what came before it. A serializer that discards block types it doesn't recognize, or that reorders, merges, or splits blocks, alters what precedes every later block.

A hand-written stream parser can cause a quieter problem by dropping a thinking block that received no text. Such a block is complete, because its `signature` carries the encrypted reasoning. The Claude SDK's stream helpers retain it. Send each response's full `content` array back to the Claude API in its original order.